Getting every required dependency installed and the built output placed in `dist/` is the first job for someone preparing to work on the Anthropic SDK for TypeScript. In a copy of anthropics/anthropic-sdk-typescript, the contributing guide handles it with the pnpm package manager: the install step comes first, and the build step follows.

```sh
$ pnpm install
$ pnpm build
```